A team lead wrote "never fetch pages from forum.example.com" in the project's CLAUDE.md because its answers are outdated. He considers the matter settled.

An instruction there isn't the right control when Claude Code's `web-fetch` subagent, the built-in helper that reads web pages for Claude, does the fetching. It starts without CLAUDE.md files, including the organization's managed one, so it doesn't see that sentence.

`WebFetch` permission rules do apply to the pages the subagent fetches, and so do `PreToolUse` and `PostToolUse` hooks that match `WebFetch`. He moves the restriction into a settings file:

```json
{
  "permissions": {
    "deny": ["WebFetch(domain:forum.example.com)"]
  }
}
```

To cover the whole organization, the rule goes in managed settings. Outside the sandbox, if Bash is allowed, Claude can still reach any URL with `curl` or `wget`.